**Q: Could someone show me what a complete client metadata file for MCP looks like? I learn better from samples.**

A Client ID Metadata Document is the JSON that an MCP client hosts at the HTTPS URL serving as its client ID. This is the example for version 2026-07-28 of the MCP authorization specification:

```json
{
  "client_id": "https://app.example.com/oauth/client-metadata.json",
  "client_name": "Example MCP Client",
  "client_uri": "https://app.example.com",
  "logo_uri": "https://app.example.com/logo.png",
  "redirect_uris": [
    "http://127.0.0.1:3000/callback",
    "http://localhost:3000/callback"
  ],
  "application_type": "native",
  "grant_types": ["authorization_code"],
  "response_types": ["code"],
  "token_endpoint_auth_method": "none"
}
```

The required minimum is `client_id`, `client_name` and `redirect_uris`. The `client_id` value must equal the hosting URL exactly and must use https, while the redirect URIs in this sample are local http addresses.